**Do async tools raise the limits in Claude Managed Agents?**

*Async tools in Managed Agents: bigger limits? And do output limits reset while a long script runs?*

No on both counts, with a single exception. Turning on async tools in Claude Managed Agents (beta header `managed-agents-2026-04-01`) leaves the value of every limit as it was, apart from the time limit for a call that becomes an MCP Task.

Nothing resets partway through a script, which is the code the agent starts in order to make tool calls. The limit on what a script outputs and the limit on the results of its calls are both counted from the script's start to its end. A long-lived script therefore accumulates toward those limits for as long as it exists.